A volunteer who maintains a community choir's app would like members to hear about rehearsal changes on their phones. The codebase has no notification code at all yet. The starting point is the setup skill in the OneSignal plugin for Claude Code, which she triggers by asking "set up OneSignal". The skill reads her project to detect the platform or framework. It guides her through uploading push credentials, and it installs and sets up the OneSignal SDK in the codebase. Setup also adds a verification helper, which is debug-only. This is the first of the plugin's three skills, ahead of credentials and verify, and any file it changes appears as a diff for her approval first.